Output token usage for a streamed Claude Messages API call shows up near the end of the Server-Sent Events, in the same JSON line as the stop reason. A payload such as `{"type":"message_delta","delta":{"stop_reason":"end_turn"},"usage":{"output_tokens":12}}` places the reason under `delta` and the count under `usage`. Code that records either value over raw HTTP should handle the `message_delta` event, then treat `{"type":"message_stop"}` as the end of the stream.